Rollouts of Claude Enterprise stall at undecided questions that carry no recorded blocker, no route to removing it and no deadline. Assigning such a question to a person does not fix this, because a name by itself is not a plan. Before the stakeholder kickoff, the administrator goes through every pending decision and notes the obstacle, what would clear it, and the date by which the decision is due. This step is called closing open items.